**Two short sentences are enough**

"Started job 12. The tests are still running." names the work and says that it isn't done. The number matters: if you offer a tool that cancels work by ID, Claude has to have that ID. Resist adding more. Wording that sounds like a conclusion can lead Claude to take the call as complete, and text from a source you don't control doesn't belong here either. These guidelines apply to the first running result (`"status": "running"`) of an async tool call on the Claude API, with a model that supports async tools.